**Q: I was going to put each customer's email address in `metadata.user_id` so requests are easy to trace. Fine?**

Don't do that. In the Claude Messages API, `metadata.user_id` must not contain identifying information, and email addresses, names and phone numbers are all ruled out. The field is an optional external identifier for the user behind a request, and Anthropic may use it to help detect abuse. Send something opaque instead: a UUID, a hash value or a similar identifier that means nothing on its own. The limit is 512 characters.

```json
{
  "metadata": {"user_id": "3f2b8c1e-7a4d-4e59-9b06-2c8d1f5a7e90"}
}
```